`"allowed_callers": ["direct"]` on a `_20260209` or later web search or web fetch tool in the Claude API limits that tool to calls Claude makes directly. The setting disables dynamic filtering, the result filtering that these versions perform through internal code execution. Bypassing that step is how these versions are used with Zero Data Retention (ZDR).

```json
{
  "type": "web_search_20260209",
  "name": "web_search",
  "allowed_callers": ["direct"]
}
```